Leila maintains a Python reporting script with a `plugins` folder sitting next to it. She wants the agent to find `my-plugin` based on where the script lives, because relative plugin paths are resolved against the `cwd` option.

The Python Claude Agent SDK loads plugins from local paths given in `ClaudeAgentOptions`. Leila builds the location with `pathlib`, starting from the script's own file, and converts it to a string when she passes it in:

```python
from pathlib import Path
from claude_agent_sdk import ClaudeAgentOptions

plugin_path = Path(__file__).parent / "plugins" / "my-plugin"

options = ClaudeAgentOptions(
    plugins=[{"type": "local", "path": str(plugin_path)}],
)
```

`Path(__file__).parent` is the directory containing the script, and `str(plugin_path)` turns the result into the text value for `path`. She then supplies `options` to `query()`. The directory she names should be the plugin's root, not a subfolder like `skills/`.